**Q: Can I keep our organization admin out of one workspace by managing membership with the Anthropic Terraform provider?**

Not through membership. Organization admins, like billing members, already hold a role in every workspace. The API rejects attempts to remove them from a workspace, and it rejects adding them too, so an `anthropic_workspace_member` resource for either kind of user isn't valid.

That resource is meant for people whose organization role is something like user or developer. For them, it manages membership in a specific workspace, and `terraform destroy` on the resource removes the user from that workspace. Leave admins and billing members out of whatever list drives your `anthropic_workspace_member` resources.